**Can I park GKE upgrades indefinitely and deal with the Agent Sandbox `v1beta1` move whenever? Cluster is on an early 1.36 patch, running self-hosted Claude Managed Agents.**

Not on that version. A GKE maintenance exclusion holds automatic upgrades, and the type depends on your version. A 1.36 patch earlier than 1.36.3-gke.1767000 needs `no_upgrades`, as does 1.37, and GKE limits how long that exclusion can last. Clusters on 1.35, or on a 1.36 patch from 1.36.3-gke.1767000, use `no_minor_upgrades`. With either type, finish moving your sandboxes from `v1alpha1` to `v1beta1` before the exclusion ends. From 1.37.2-gke.1325000, GKE removes `v1alpha1`, and no sandbox starts without the move.